**Header shows `kind=predecessor_missing; pattern=not_applicable`. Meaning?**

That is the chain check in Claude API preserved thinking. Each `thinking` block's `signature` records the thinking block that came before it, so the blocks form a chain. `predecessor_missing` and `predecessor_reordered` are the kinds reported when a block was removed from the middle or blocks were re-ordered, while the rest of the conversation prefix is intact.

Replay thinking blocks as a contiguous window of the original sequence. You may drop blocks from the front or from the back, but never from the middle. If something forces you to strip thinking, make that strip deterministic and record it, so later requests replay the history identically.